# Design note: keys and input in Claude Code 2.1.326

Several prompts in Claude Code moved to the same input pattern in version 2.1.326 (November 16, 2026): a list, the arrow keys, and Enter. This note records those prompts and two other input changes from that release.

## `/plugin` questions

The questions asked when you uninstall, remove or switch in `/plugin` had accepted the single letters `y`, `n` and `u`. The release turned them into lists. Arrow keys and Enter answer them, Esc cancels, and the three letters stopped working as answers.

## Approving a subagent's plan

The card on which you approve a plan from a subagent was changed to two choices:

- "Yes, and switch to default (ask each time) for this session"
- "No"

You pick one with the arrow keys and Enter. Typed text moves to No. The label of the first choice states a second effect: approving also switches the session to default, which asks each time.

## Quitting from agent view

Consider pressing `←` in an empty conversation and then quitting agent view. Earlier versions left that session running for 5 minutes. With 2.1.326, any of these three ways of quitting ended the session:

- Ctrl+C twice
- Ctrl+D twice
- `/exit`

## The mouse wheel in tmux

A notice used to tell tmux users that the mouse wheel needs `set -g mouse on` in fullscreen. The release removed it, since the wheel scrolls without that setting.